Callers of the Claude API's beta memory endpoints can choose whether a returned `memory` or `memory_version` carries its `content`. Someone who wants the text of a stored document asks for `full`, and someone who can do without it asks for `basic`. That choice is made through an optional query parameter named `view`, of type `BetaManagedAgentsMemoryView`, which the Retrieve a Memory endpoint accepts:

```
GET /v1/memory_stores/{memory_store_id}/memories/{memory_id}?view=basic
```